Suppose an application calls Claude Fable 5.1 through the Messages API on Amazon Bedrock's `bedrock-mantle` endpoint and its team wants Claude Fable 5.2. That version is not among the `bedrock-mantle` models, and neither is Claude Mythos 5.2. Amazon Bedrock has two endpoints for calling Claude models, and `bedrock-mantle` does not serve every model that the other one does. Claude Fable 5.2 and Claude Mythos 5.2 are served on the other one only, `bedrock-runtime`.